Out of habit from years of writing web backends, Lars hands problems back as data. In the MCP server that gives Claude tools for his bike shop's inventory, a failed stock update ends like this:

```python
return {"error": "No part has that number."}
```

Inspecting a failed call, he notices that nothing marks it as a failure. In version 2 of the MCP Python SDK, returning an error this way sends the message but does not set `isError`, the result field that flags a failed tool, to true. The failure therefore looks like a successful answer.

Raising `ToolError` sends the message and also sets `isError` to true:

```python
from mcp.server.mcpserver.exceptions import ToolError

# Inside the stock update tool:
raise ToolError(
    "No part has that number. "
    "Ask the shop assistant to check the label."
)
```

Lars also adds the second sentence, because his original text never told Claude what to do next.